The Claude Files API scopes uploaded files to the workspace. A file is not tied to the end user, conversation, or session in which it was uploaded. Any API key that has access to a workspace can access every file uploaded to that workspace, so the whole workspace shares one pool of files.